A script that automates a Claude Managed Agents session through the ant CLI should rely on `ant beta:sessions:events stream` and `ant beta:sessions:events send` to stream and send session events. The live terminal view is meant for a person at the keyboard and depends on an interactive terminal. That view comes from `ant beta:sessions connect` (CLI 1.32.0 or later), which has this requirement unless `--web` is passed.